A video engineer testing compression wants uncompressed Zoom meeting footage on disk. Calling `StartRawRecording()` in the Windows Meeting SDK creates no file, so his app has to write the frames itself.

`SaveToRawYUVFile`, from the raw video capture guide of the Zoom plugin in Anthropic's knowledge-work-plugins repository, does that. It opens `output.yuv` in binary append mode, so each frame follows the previous one, and writes the YUV420 planes in the order Y, U, V. The Y (brightness) plane is width × height bytes, and the U and V (color) planes are each a quarter of that size.

```cpp
std::ofstream outputFile("output.yuv", std::ios::out | std::ios::binary | std::ios::app);
if (!outputFile.is_open()) return;

size_t ySize = data->GetStreamWidth() * data->GetStreamHeight();
size_t uvSize = ySize / 4;

outputFile.write(data->GetYBuffer(), ySize);
outputFile.write(data->GetUBuffer(), uvSize);
outputFile.write(data->GetVBuffer(), uvSize);
outputFile.close();
```

Here `data` is the `YUVRawDataI420*` frame.